**Replies over `agent.thread_message_sent` versus plain assistant messages**

`agent.thread_message_sent` carries a subagent's reply to its coordinator in Claude Managed Agents (beta), and it is never previewed. A plain assistant message in the subagent's own thread is. The consequence is that a worker whose only output is its report streams no deltas, even when the client opted in with `event_deltas[]` on the correct thread stream. Producing a live preview takes a prompt that makes the subagent write its answer as a plain assistant message first and report to the coordinator only afterward.